Gabriel's event-planning script handles exactly one function request from Claude and then prints the reply. When Claude asks for a second lookup, the script ends without an answer.

He needs a manual tool-use loop. With the Claude TypeScript SDK, a `while (true)` keeps calling the API until `stop_reason` is no longer `"tool_use"`, which means Claude has given its final answer. Here `client` is his SDK client, `tools` holds his tool definitions, `messages` holds the conversation, and `runTool(name, input)` is his own function that runs the requested tool:

```typescript
while (true) {
  const response = await client.messages.create({
    model: "claude-sonnet-5",
    max_tokens: 1024,
    messages,
    tools,
  });

  if (response.stop_reason !== "tool_use") {
    for (const block of response.content) {
      if (block.type === "text") console.log(block.text);
    }
    break;
  }

  messages.push({ role: "assistant", content: response.content });

  const toolResults = response.content
    .filter((block) => block.type === "tool_use")
    .map((block) => ({
      type: "tool_result",
      tool_use_id: block.id,
      content: runTool(block.name, block.input),
    }));

  messages.push({ role: "user", content: toolResults });
}
```

Each pass records Claude's turn, answers every `tool_use` block with a `tool_result`, and sends those results as a user message.